**A runner's 5-second check before each session**

Five seconds is how long a Claude Code runner keeps trying to reach the self-hosted Agent Proxy ahead of every session, provided that the runner has the proxy's address. Within that time it must both connect and finish a TLS handshake. A runner that doesn't manage this fails the session. To spot this failure, search for the text `reach the self-hosted agent proxy at`, which appears together with the host, the port, and the reason.